**Questions about the bootstrap headers helper in Claude Desktop on 3P**

*What does the helper do?*
On third-party (3P) deployments, Claude Desktop can fetch configuration from a bootstrap server. `bootstrapHeadersHelper` ("Bootstrap headers helper script", a string, since 1.32885.1) holds the absolute path of an executable that prints request headers for that fetch as a JSON object.

*What might a helper look like?*
This example shell script reads a token from a file. It takes no arguments, because the app passes none.

```sh
#!/bin/sh
printf '{"Authorization": "Bearer %s"}' "$(cat /opt/example/token)"
```

*Does it run for every request?*
No. The app reuses the script's output for a few minutes.

*What if `bootstrapHeaders` sets the same header?*
The helper's output is merged over the static headers, so the helper's value is used.

*Do the headers go anywhere besides the bootstrap endpoint?*
They also reach a plugin marketplace when two conditions both hold: the marketplace is on the bootstrap server's own origin, and its `allowedPluginMarketplaces` entry sets `credentialKind: "inferenceCredential"`. This covers the static headers and the helper's headers.

*Can the bootstrap server itself return the helper path?*
It cannot, since the key is labeled MDM only and is ignored in the response. Set it in an MDM profile or the local configuration file.

*Which keys can the server return?*
Any key that has neither the MDM only label nor the Admin Console only label. Such a key has three possible homes: a bootstrap response, an MDM profile or the local configuration file.